Saving a change to `compose.config.yaml` is only the first part of reconfiguring a self-hosted Claude Managed Agents server that runs on Docker Compose. The server also has to be restarted, which you do from the folder containing that file:

```bash
docker compose restart cma-server
```

This command reports success whether or not the server manages to start with the new settings. The word to look for is `healthy`, and the command that shows it is `docker compose ps cma-server`.